**Our support inbox is too big to sort by hand. Can Claude do it?**

*Someone on my team reads every incoming ticket and forwards it to the right group. We can't keep up.*

Claude can take on that job. The task you're describing is called ticket routing: each customer support ticket gets classified and then sent to the right destination. Claude can classify and route support tickets at scale, and Anthropic publishes a production guide on Claude Platform, titled "Ticket routing," that covers best practices for doing so. Pick that guide over the separate "Customer support agent" guide, which is about building chatbots. Your problem is sorting and directing tickets, so ticket routing is the match.